**What to verify once baseline scores arrive**

With the unmodified Claude app scored across the full eval, one comparison comes before the first change is applied. Compute the mean over the cases meant for analysis (train) and the mean over the held-out cases (test). A gap small enough to be noise means the hill-climb can proceed. A larger gap means the division should be discarded and drawn again ahead of round 1. That remedy is re-drawing the train/test split.